**I toggled "Allow for your organization" off and on again for Inference hooks. I figured inspection would pick up where it left off, but our server gets no traffic.**

Re-allowing the feature never restarts inspection by itself. **Allow for your organization**, found in the **Data and privacy** settings of a Claude Enterprise organization, is the outer switch for Inference hooks. Turning it off stops all checks and makes the Inference hooks settings unavailable until it is on again.

Turning it back on does two things: it forces **Enforce verdicts** off, and it clears the circuit breaker if sustained server failures had tripped it. To resume sending checks to your AI security server, open the Inference hooks settings page and turn **Enforce verdicts** on.